A print shop's job-tracking software, written in C#, should greet each new order with a short note from Claude Opus 4.6. The shop runs on AWS, so the call goes through Amazon Bedrock.

Anthropic's C# SDK supplies `AnthropicBedrockClient` in the `Anthropic.Bedrock` namespace. Build it from `AnthropicBedrockCredentialsHelper.FromEnv()`, which is awaited, and throw if no credentials come back. The request type lives in `Anthropic.Models.Messages`.

```csharp
using Anthropic.Bedrock;
using Anthropic.Models.Messages;

AnthropicBedrockClient client = new(
    await AnthropicBedrockCredentialsHelper.FromEnv()
    ?? throw new InvalidOperationException("AWS credentials not configured.")
);

var response = await client.Messages.Create(new MessageCreateParams
{
    Model = "global.anthropic.claude-opus-4-6-v1",
    MaxTokens = 256,
    Messages = [new() { Role = Role.User, Content = "Hello, world" }],
});
```

Pin the SDK to the last major version before API version `2026-10-21`. The latest SDK sends that version by default, and models numbered 4.6 or lower, including Claude Opus 4.6, don't support it on Bedrock and can return a 400 error.